The incident tracker shows how many gate violations made it to production before a team adopted hooks and how many did afterwards. That comparison serves as the lagging indicator for Claude Code hooks acting as approval gates, such as a release gate that blocks until an approval is recorded. An earlier signal comes from how long work waits at each gate, which is the leading indicator.